# Runbook: Work Paused at `budget_reached`

**Applies to:** Claude Managed Agents sessions (beta `managed-agents-2026-04-01`) that were created with a `budget`, the hard USD spend cap measured at list prices. Commands use cURL.

**Step 1. Prepare the headers.**

```bash
HEADERS=(
  -H "Content-Type: application/json"
  -H "x-api-key: $ANTHROPIC_API_KEY"
  -H "anthropic-version: 2026-10-21"
  -H "anthropic-beta: managed-agents-2026-04-01"
)
```

**Step 2. Choose a new cap.** A replacement cap can be set above or below the old one, on the condition that it is greater than the list cost the session has consumed so far.

**Step 3. Convert dollars to cents.** The `amount` field takes minor units as an integer inside a string. A $40.00 cap is `"4000"` and a $25.00 cap is `"2500"`. Typing `"40"` asks for forty cents.

**Step 4. Send the update to the session's own URL.**

```bash
curl -X POST https://api.anthropic.com/v1/sessions/$SESSION_ID \
  "${HEADERS[@]}" \
  -d '{ "budget": { "type": "limit", "max_list_cost": { "amount": "4000", "currency": "USD" } } }'
```

Once the update is accepted, the work that was paused at `budget_reached` resumes.

**Caution: the null body cannot be undone.** The same endpoint also accepts this request:

```bash
curl -X POST https://api.anthropic.com/v1/sessions/$SESSION_ID \
  "${HEADERS[@]}" \
  -d '{ "budget": null }'
```

It deletes the spend cap altogether, and the session can never receive a budget again. An operator who wants more room while keeping a ceiling should send a larger `max_list_cost` as in step 4. Reserve `null` for a session that is meant to run uncapped from then on.